**`vault_ids` has no per-server mapping. What decides which secret goes to which MCP server?**

The URL does. For each MCP (Model Context Protocol) server, Claude Managed Agents (beta) compares the `url` in the agent's `mcp_servers` entry with the `mcp_server_url` on the vault's credentials and picks the credential that refers to the same server.

Before comparing, it normalizes both sides: the scheme and host are lowercased, and default ports and trailing slashes are stripped. Given this agent entry:

```python
{"type": "url", "name": "github", "url": "https://api.githubcopilot.com/mcp/"}
```

a credential whose `mcp_server_url` is `https://api.githubcopilot.com/mcp` matches, since only the final slash differs. With no match, the connection is attempted unauthenticated.